An outside contractor is joining a theater chain's seat-booking project, and the lead developer wants him to work on promotional-copy instructions without touching the pricing instructions. The plan is to give each bundle its own workspace inside one Google Cloud project.

That plan fails on Claude Models on Google Cloud (Anthropic managed). The bundles are Agent Skills, packages of instructions and resources that Claude uses when relevant. Each Skill does belong to exactly one workspace, but an IAM role applies to every workspace in the Google Cloud project. A role granted to the contractor for the promotional workspace applies to the pricing workspace as well, so workspaces don't separate who can read, use, or manage Skills.

Separate access takes separate projects. The lead puts the pricing Skill in one Google Cloud project, puts the promotional Skill in another, and grants the contractor a role only in the second.